A restaurant group in New York wants an agent to summarize inventory every Friday at 8 p.m. local time. The current script converts that to server time by hand, and someone has to correct it when the clocks change.

Claude Managed Agents (beta) has deployments, which start agent sessions on a cron schedule. The CreateDeployment request carries a `schedule` object with three keys: `type`, `expression` and `timezone`. The time zone is stated right beside the cron expression:

```json
"schedule": {
  "type": "cron",
  "expression": "0 20 * * 5",
  "timezone": "America/New_York"
}
```

Here `type` is `cron`, the expression `0 20 * * 5` means 20:00 on Fridays, and `timezone` names New York. The rest of the request needs `agent` and `environment_id`. The response's `schedule.upcoming_runs_at` lists the next fire times, so the developer can confirm the expression does what was intended.